**`available_tools_limit_exceeded`: the 4 MB size limits**

Besides tool counts, `available_tools_limit_exceeded` reports size problems. The Claude Messages API returns it in `error.details.error_code` on a 400 error in two size-related cases under the `inline-tools-2026-09-15` beta. In one, the tool definitions sent after the first user message that are still available after any message add up to more than 4 MB (4,194,304 bytes). In the other, the rendered tool text is larger than 4 MB (4,194,304 bytes). Exceeding either one is enough.